**Q: Compiler can't resolve `com.anthropic.models.beta.sessions.BetaManagedAgentsModel`. Aren't all the Claude Managed Agents classes in one Java package?**

They are split. `BetaManagedAgentsModel` sits in `com.anthropic.models.beta.agents`, together with the `auto` permission policy class (Java SDK 2.63.0+) and the two web tool configs. The classes used to start a session sit in `com.anthropic.models.beta.sessions`:

```java
import com.anthropic.models.beta.agents.BetaManagedAgentsAutoPolicy;
import com.anthropic.models.beta.agents.BetaManagedAgentsModel;
import com.anthropic.models.beta.agents.BetaManagedAgentsWebFetchToolConfigParams;
import com.anthropic.models.beta.agents.BetaManagedAgentsWebSearchToolConfigParams;
import com.anthropic.models.beta.sessions.BetaManagedAgentsAgentParams;
import com.anthropic.models.beta.sessions.BetaManagedAgentsSessionAsyncToolsEnabledParams;
import com.anthropic.models.beta.sessions.SessionCreateParams;
```

Change `sessions` to `agents` in your import. Watch for the reverse mistake too: `BetaManagedAgentsAgentParams`, the agent reference that a session takes, is a `sessions` class, as are `SessionCreateParams` and `BetaManagedAgentsSessionAsyncToolsEnabledParams`.